**Q: Someone at a conference told me a food bank in Ohio now ships software features in about a day or a day and a half using Claude. Did I hear that correctly?**

You did. According to Anthropic's case study, Mid-Ohio Food Collective ships new features from idea to production in 24 to 36 hours with Claude. The same journey used to take two to three months. The figure covers new features across FreshTrak, the Food Collective's software platform, which runs at some 2,500 pantries, soup kitchens, shelters and food banks. People still review the work: nothing merges without a human engineer's approval, passing automated tests, and at least one round of Claude-assisted code review on the pull request.